"Service" and "sandbox" are distinct terms in Claude Managed Agents. The service consists of three things: the API, the agent loop, and the storage for agents, sessions, and session history. A sandbox is an isolated workspace, such as a container or a VM, in which an agent's tools run commands and work on files. A customer can host the sandboxes alone, or host the sandboxes together with the service.